Over breakfast, a wealth manager named Desmond reads about an outside development that could matter to some of the households he serves. His Wealthbox CRM holds many clients and a list of prospects, and he has two questions: who is this likely to touch, and what should be done next?

Both questions are handled by `identify-clients-affected-by-change`, a skill in the Wealthbox plugin for Claude. The skill reads an external change, meaning something that happened outside the firm, and determines which Wealthbox clients or prospects are likely to be affected. It also determines what follow-up should occur. Prospects are in scope along with existing clients, so the people Desmond hasn't yet signed are considered too. The result names those who are likely to be affected, which is a judgment of likelihood and not a certainty.